`model` is the optional field of a TypeScript Agent SDK `AgentDefinition` (the configuration of a programmatically defined subagent) that overrides the model for that agent. It accepts a full model ID or an alias such as `'fable'`, `'opus'`, `'sonnet'`, `'haiku'` or `'inherit'`. The `'inherit'` value uses the model of the agent that spawned this one. Omitting `model` is a separate case: Claude Code then picks the model in the subagent model order.

```typescript
const agent: AgentDefinition = {
  description: "Use for file summaries",
  prompt: "You summarize files.",
  model: "haiku"
};
```